**What happens when a Claude project's knowledge gets too big?**

*I've been adding files to my project for months and must be near the limit. Is there a setting I need to switch on to get more room?*

On a paid Claude plan, you don't have to switch anything on. When the project knowledge, meaning the documents, text files and code snippets uploaded to a classic project, approaches the context window limit, Claude automatically enables RAG mode. RAG mode expands the project's capacity. The condition to check is your plan, because this automatic expansion is for people using a paid Claude plan.